**Turned on Vim mode in Claude Code, pressed Enter in INSERT mode for a new line, and it sent my half-written prompt. Bug?**

That's the intended behavior. Claude Code's Vim mode departs from standard Vim here: Enter still submits the prompt while you're in INSERT mode.

To insert a newline without sending anything, use one of these instead:

* `o` in NORMAL mode
* `O` in NORMAL mode
* Ctrl+J

Ctrl+J adds a line break in every terminal with no setup, so it's a dependable choice for multiline prompts. Keep Enter for the moment the prompt is finished and ready for Claude.